# What is taken away, and when it returns, during an MCP tunnel certificate option change

Replacing a Claude Enterprise MCP tunnel install with one that uses a new certificate option can temporarily shrink the tunnel. Capacity is removed for two separate reasons.

**To respect the client limit.** Pods and hosts are both tunnel clients, and all installs together should run at most three. Beyond three, one client can be refused. On Helm, the second install's `gateway.replicaCount` is chosen to fit that total. Two starting points need something removed before the second install arrives:

- A tunnel with two added Docker Compose hosts gives up one of them.
- A Helm tunnel with three clients already running lowers one install's replica count and applies the change.

**To remove the first install early.** This path applies only when all three conditions hold: the second install needs a certificate authority (CA) that isn't on the tunnel yet, another install uses the tunnel's second CA, and no other install except added hosts shares the first install's CA. The first install's added hosts are then removed, followed by the install itself, and only afterward is the second install set up.

**When hosts come back.** A host removed for either reason returns through the same step, with the second install as its first host. That step belongs to the second phase of the change, which continues only when the second install passes the setup page's tool call test. The same test gates moving any remaining added hosts and removing a first install that wasn't removed early. If the test hasn't passed, the removed hosts stay out for now.